Claude Sonnet 5.6, Claude Haiku 5.5, Claude Opus 5.6 and Claude Fable 5.2 share three strengths that concern the kind of input they work with: long-context handling, image processing and multilingual tasks. Each of these current Claude models has a context window of 1M tokens, accepts both text and images as input, produces text as output, and has multilingual capabilities.